**Q: How do Binder Gauntlet's jobs end up on our GPU nodes, and what do I have to find out to make that happen?**

Route B of Anthropic's Binder Gauntlet plugin, which runs GPU steps as Kubernetes Jobs, needs two pieces of site information. The first is the GPU resource name that your device plugin advertises, which is `nvidia.com/gpu` unless your platform team says otherwise. The second is the node labels and taints on your GPU pool, which become the Job's `nodeSelector` and `tolerations`. These vary by cloud and by site. If your role may read nodes, the cluster README suggests this command:

```bash
kubectl --context <ctx> get nodes --show-labels
```

If your role can't read nodes, ask for the values instead.